The "Company brain" starter instruction in the Claude Tag guide for startups is a message, opening with "@Claude remember for this channel," that sets how Claude answers questions in a Slack channel. Claude is told to answer from the team's code, docs and past threads and to link its sources. When sources disagree, it checks the code, gives the current answer and flags the stale doc. When unsure, it says so and tags the owner. Thread decisions are recorded in a place the team fills in for the "[docs location]" placeholder, and anything bound for a client requires a human check first.